Four JSON fields are enough for an app that uses a client assertion to unlink a user who signed in with Claude (beta). Two say what to revoke and for which app: `token`, set to the user's newest refresh token, and `client_id`. Two authenticate the client: `client_assertion`, and `client_assertion_type` with the JWT bearer value. Posting them ends the sign-in connection (the lasting account link) for good, and their destination is the revocation endpoint, called here in Python with `httpx`:

```python
import os
from pathlib import Path

import httpx

assertion_file = Path(os.environ["CLIENT_ASSERTION_FILE"])

response = httpx.post(
    "https://auth.claude.com/v1/oauth/revoke",
    json={
        "token": os.environ["USER_REFRESH_TOKEN"],
        "client_id": "clid_01ABcDeFgHiJkLmNoPqRsTuV",
        "client_assertion_type": "urn:ietf:params:oauth:client-assertion-type:jwt-bearer",
        "client_assertion": assertion_file.read_text().strip(),
    },
    timeout=10,
)
```